The tunnel edge, in MCP tunnels on Claude Platform (research preview), is the set of Cloudflare edge servers that cloudflared, the connector running in your network, dials out to. Those servers use the IP ranges `198.41.192.0/19` and `2606:4700:a0::/44`, on port 7844 over both TCP and UDP. Responsibility is split between two companies: Anthropic provisions and controls the tunnel that runs over these servers, and Cloudflare operates the underlying network.